# How to verify a new Claude Tag setup

Claude Tag is Claude working in a team's Slack channels, available on Team and Enterprise plans. All verification happens in Slack, either in a channel Claude was added to at launch or in any other channel of the paired workspace. Run check 1 after you launch. Run checks 2 and 3 only if you connected what they test.

**1. Confirm that Claude responds.** If the channel wasn't selected at launch, add Claude first, then mention it:

```text
/invite @Claude
```

```text
@Claude summarize what this channel decided this week and list any open questions
```

You've passed when Claude answers in a thread under your message and the reply ends with a footer that names the model and offers a **Configure** link.

**2. Confirm a tool connected with Claude's own account.** Start a new thread and ask:

```text
@Claude what can you access from this channel?
```

Follow with a small request that a read-only account can handle. For an issue tracker:

```text
@Claude pull the five most recent issues from our issue tracker and post them here
```

For a data warehouse, ask for a row count from one table. For a support tool, ask for the newest open tickets, and for a document store, ask Claude to find a file by name. Three things must be true: the first reply lists your connected tools, the second returns data, and the tool's audit log shows the request under Claude's account.

**3. Confirm GitHub.** Name a repository you granted:

```text
@Claude list the open pull requests in your-org/your-repo and who each one is waiting on
```

This check passes when Claude lists the pull requests.